How an install was deployed determines the connect token replacement steps for a Claude Enterprise MCP tunnel. A host running the tunnel stack under Docker Compose takes the Docker Compose steps. In a cluster, ask where the token's Secret comes from: creating it by hand leads to the Helm steps, and a tool that writes it leads to the steps for Helm with a secrets tool. Someone applying manifests with Kustomize, `kubectl apply` or Argo CD borrows the Helm steps at any point where that tool has no instructions.